**Exercise: put the chain in order (Managed Agents, Rust SDK)**

*Task.* Arrange these calls from Anthropic's Rust SDK into code that creates a Managed Agents (beta) coding agent on `claude-opus-5-6` with no web tools: `.system(...)`, `.build()`, `.model(...)`, `.add_tool(...)`, `.name(...)`, `.default_config(...)` and two uses of `.add_config(...)`.

*Solution.* The calls split into two chains. All the types come from `anthropic::types::beta::agents`.

```rust
let toolset = BetaManagedAgentsAgentToolset20260401Params::new()
    .default_config(
        BetaManagedAgentsAgentToolsetDefaultConfigParams::new()
            .permission_policy(BetaManagedAgentsPermissionPolicy::auto()),
    )
    .add_config(BetaManagedAgentsWebFetchToolConfigParams::new().enabled(false))
    .add_config(BetaManagedAgentsWebSearchToolConfigParams::new().enabled(false));
let params = AgentCreateParams::builder()
    .name("Coding Assistant")
    .model("claude-opus-5-6")
    .build()
    .system("You are a helpful coding assistant.")
    .add_tool(toolset);
let agent_id = client.beta().agents().create(params).await?.id;
```

*Why the first chain looks this way.* The agent toolset is represented by `BetaManagedAgentsAgentToolset20260401Params`. Its `.default_config(...)` accepts a `BetaManagedAgentsAgentToolsetDefaultConfigParams`, and the permission policy travels inside that value. The `auto` policy used here can still pause a call until the developer approves it. Each `.add_config(...)` supplies one tool's config, so the method repeats.

*Why there are two configs.* Web fetch and web search each have their own config type, and disabling both takes one `.enabled(false)` apiece. They stay off unless the job needs the web.

*Why `.build()` sits in the middle.* The builder from `AgentCreateParams::builder()` takes the name and the model. The system prompt and the toolset come afterwards, chained onto the value that `.build()` hands back. A solution that places `.build()` last has put `.system(...)` and `.add_tool(...)` on the wrong side of it.